Failure handling for a dynamic workflow run in Claude Managed Agents (beta) can be specified in the agent's system prompt, because the agent writes its workflow from that prompt. A line of this kind says that the run should continue when an individual agent fails and how the affected item should be reported. For a contract-review agent:

```text
One agent failing must not fail the run. List a contract whose agent failed as not covered.
```